**`screenshot` and `zoom` compared**

`screenshot` and `zoom` are the two image-returning members of `computer_toolset_20260801`, the Claude API computer use toolset. `screenshot` takes `{}` and captures the full display. `zoom` takes `region` as `[x0, y0, x1, y1]`, giving the top-left and bottom-right corners, and captures just that area at full resolution. Your application returns the zoom image scaled to fit within your usual screenshot dimensions, keeping its aspect ratio.

```json
{
  "type": "tool_use",
  "id": "toolu_...",
  "name": "zoom",
  "toolset_name": "computer",
  "input": { "region": [100, 200, 400, 350] }
}
```